**Q: `claude -p --cloud <session-id>` doesn't even show me the answer. What's it for?**

It's for getting an instruction into a running Claude Code cloud session without staying attached to it. The command queues a single message and exits without waiting for a reply, which suits three situations:

* Steering a long-running session, for example redirecting Claude partway through a large refactor.
* Queuing the next step while the current one is still finishing.
* Sending follow-ups from a CI script.

```bash
claude -p "When the tests pass, update the API documentation" --cloud <session-id>
```

Run it on any machine where you're logged in with `claude auth login`. To read how Claude responded, open the link that the command prints.